An administrator who has pinned Claude Code to specific Amazon Bedrock model IDs may not want users to keep seeing earlier versions as choices. Claude Code allows for this: after the pins are in place through variables such as `ANTHROPIC_DEFAULT_OPUS_MODEL`, older versions can be hidden from the `/model` picker as well.